**Max number of workspaces per telemetry destination list in the Claude API?**

1,000. A telemetry destination's workspace list in the Claude API can hold at most 1,000 workspaces. That list is the one you extend with `POST /v1/organizations/telemetry_destinations/{destination_id}/workspaces/{workspace_id}`, one workspace per call.

The cap counts entries on the list, and those entries mean different things by mode. Under `include`, they are the workspaces whose spans go to the destination, so up to 1,000 can be named for coverage. Under `exclude`, they are the workspaces left out, so up to 1,000 can be named for omission. A destination whose `workspaces.type` is `all` keeps no list at all.